"It's asking for the environment key, so let's give it one," a teammate writes after a photo-book layout agent's container exits without running a single command.

With self-hosted sandboxes in Claude Managed Agents (beta), that reading is wrong. A worker that has no usable work item secret and no environment key exits with an error naming the key and runs no tool calls. An older worker exits the same way. Adding the key would expose a credential for every session in the environment to the agent's commands, which can read the worker's environment variables.

Two checks apply instead. First, confirm the worker's version: at least `ant` CLI 1.32.0 (1.33.0 for memory stores), Python SDK 1.5.0, TypeScript SDK 0.125.0, or Go SDK 1.72.0. Second, confirm that the launcher delivers the work item's secret to the sandbox, for example as `ANTHROPIC_WORK_SECRET`.